Effort is one of the Claude API controls for thinking spend. At a lower effort level, Claude thinks less frequently and for a shorter time, and since thinking tokens are billed as output tokens, the cost of thinking falls. The risk is reduced quality on hard tasks. Developers should run their own prompts at different effort levels and compare the results before settling on one.